**How the browser toolset differs from a tool you define yourself**

A user-defined tool in the Claude API needs a name, a description and a JSON Schema for its inputs. The browser toolset, which lets Claude operate a browser that your application runs, is declared differently.

| | User-defined tool | Browser toolset |
|---|---|---|
| `tools` entry | `name`, `description`, `input_schema` | `{"type": "browser_toolset_20260801"}`, with no `name` |
| What the entry covers | one tool | a set of member tools |

No beta header accompanies the browser entry. From that one declaration, Claude can call `navigate`, `read_page`, `left_click`, `type`, `screenshot` and other members, frequently more than one in a turn. Code that routes these calls should read two fields on each `tool_use` block: `"toolset_name": "browser"` marks the block as a browser call, and `name` says which member to run. The `input` object contains that member's parameters and nothing else.

Declaring the toolset does not switch on every member. Four start disabled: `javascript_exec`, `file_upload`, `read_console` and `read_network`. To add one, you adjust the existing entry through its `configs` map:

```json
{"type": "browser_toolset_20260801", "configs": {"javascript_exec": {"enabled": true}}}
```

Two conditions should both hold before you do this. Your executor, meaning the code that performs Claude's actions, must implement the member, and the task must need it. For `javascript_exec` a third condition applies: it executes with the full privileges of the page, so the session must hold no credentials.